**Decision guide: finding and sorting material for a 3P update**

Claude writes 3P updates, team reports made of Progress, Plans and Problems, by following a guide in the internal-comms skill of Anthropic's anthropics/skills repository. Two decisions shape the content: where to look, and where each finding belongs.

*Where should Claude look?* The guide says to pull from available tools whenever possible, and it names what to seek in each.

- Slack offers posts from team members with their updates. Posts in large channels with lots of reactions are the ideal targets.
- Google Drive offers docs, and the ones to seek come from critical team members and have many views.
- Email is worth reading when a message has many responses or a lot of content that seems relevant.
- The calendar points to non-recurring meetings of high importance, product reviews among them.

If none of these is accessible, Claude can ask the user what the update should cover.

*Where does a finding go?*

- If it is something the team has accomplished, especially a thing shipped, a milestone achieved or a task created, it belongs under Progress.
- If it is something the team means to do in the coming period, it belongs under Plans, where the focus is on items that are top-of-mind or really high priority.
- If it is slowing the team down, it belongs under Problems. A shortage of people, a bug or blocker that stops the team from moving forward, and a deal that fell through all qualify.